**`/update-config` context use**

The `/update-config` command of Claude Code became much lighter on context in version 2.1.326. In the terminal it now uses about 13,000 tokens of context, where it used 93,000 before. A second improvement in that release concerns settings edits that get rejected: the rejection now quotes only the settings that were changed.